# Worked Example: Acquiring GSE309891, Stage by Stage

The GEO/SRA data acquisition workflow in the nextflow-development skill, part of Anthropic's bio-research plugin, is designed for reanalyzing published datasets, validating findings, or comparing results against public cohorts. Its workflow overview uses this request as an illustration: "Find differentially expressed genes in GSE309891 (drug-treated vs control)".

**Fetch study info.** The workflow queries NCBI/SRA, retrieves metadata, detects the organism and identifies the data type.

**Present a summary.** The user sees the organism, genome, data type, pipeline, sample count and size. In the illustration, the values are Human, GRCh38, RNA-Seq, the rnaseq pipeline, 12 samples (6 treated, 6 control) and about 24 GB.

**First decision point.** The user confirms the genome and pipeline.

**Select samples.** Samples are grouped by condition, here treated and control, and shown to the user.

**Second decision point.** The user selects the subset of samples to download.

**Download FASTQs.** The raw sequencing files are fetched with parallel transfers and auto-resume. The illustration lists 24 files, counting both R1 and R2.

**Generate the samplesheet.** SRR accessions are mapped to the downloaded files, R1 and R2 reads are paired, and conditions are assigned.

**Hand off.** With the samplesheet written, nf-core pipeline execution takes over, continuing with Step 1 of the skill's main workflow.